**How is a dashboard from the data plugin's `/build-dashboard` skill laid out on the page?**

The skill, from the Data Analyst plugin in Anthropic's anthropics/knowledge-work-plugins repository, gives Claude a standard pattern and tells it to adapt that pattern to the content. At the top sit 2-4 KPI cards, panels that show headline numbers. The middle section holds 1-3 charts for trends and breakdowns, and the primary chart gets the largest area. At the bottom there can be a detail table for drill-down data, which is sortable and scrollable. The table is optional. Filters go either in the header or in a sidebar, depending on complexity. In the standard pattern, the header has the dashboard title on the left and filters on the right.